**Telling whether a channel stores its own reply mode**

Whether a Slack channel stores a reply mode (how Claude takes part in that channel) can be read from the Anthropic Terraform provider. If the channel does store one, the channel itself is named as the origin of the value. If it stores none and the request sets `include_inherited=true`, the origin is given as `default`. Both outcomes appear in `items.sources.reply_mode`, part of the `anthropic_beta_claude_tag_slack_channels` data source.

```text
Attribute: items.sources.reply_mode
mode stored on the channel               -> the channel
no stored mode, include_inherited=true   -> default
```